Priya, a backend developer, has added two hosted tool servers to Claude Code through MCP (the Model Context Protocol, which gives Claude tools beyond its built-in set). One line of `claude mcp list` reads `Failed to connect`, the other reads `! Needs authentication`, and she assumes both are the same login trouble.

They point to different things. In Claude Code, `Failed to connect` and `Connection error` both mean the server never started or its URL gave no response. An HTTP server can also land in either status when it rejects the token set in `headers.Authorization`. `! Needs authentication` appears when the server expects a token that hasn't been configured.

Priya should therefore check the URL and the existing token for the first server. The second uses OAuth, so she runs `/mcp` in a session, selects it and chooses `Authenticate` to sign in through her browser.